**Finish webhook setup in GitLab** is the dialog that claude.ai shows when an organization syncs a plugin marketplace from GitLab and the GitLab access token can't create the webhook for automatic sync. It gives you a webhook URL and a token, which you add in your GitLab project under **Settings > Webhooks**. Claude shows the token only once, so copy it into GitLab before you close the dialog. The access token comes from the organization's GitLab configuration, a feature in public beta that applies only to plugin marketplace sync.